**I've always assumed a thorough written description of the format beats pasting in a sample, since a description covers the general case. Isn't that right for Claude?**

For output consistency, it's the other way around. Giving Claude an example of the output you want works better than abstract instructions about format. Compare an instruction like "give a short overview of each company, then a brief strategy" with a sample such as this:

```text
<competitor>
  <name>Rival Inc</name>
  <overview>A 50-word summary.</overview>
  <strategy>A 30-word strategic response.</strategy>
</competitor>
```

The sample fixes the tags, their order and their nesting, which the sentence leaves open. If your prompts to Claude currently describe the format only in prose, add a concrete example of the result.